A writer covering Claude Sonnet 5.6 may need two different links, depending on the question. For how Anthropic introduced the model, the launch post is on anthropic.com at https://www.anthropic.com/claude-opus-5-6-and-sonnet-5-6, and it is labeled the announcement. For the safety evaluations of Claude Sonnet 5.6 and the decisions made about deploying it, the address is https://www.anthropic.com/document/claude-opus-5-6-sonnet-5-6-system-card. That second document, the one that reports on safety and deployment, is the model's system card.